Anthropic's `k12-lesson-differentiation` skill, which adapts an existing lesson into tiered versions, has a short rule about design systems for the Design canvas that holds a lesson's printable pages. Claude is told to use a design system in two cases: when one is marked as the default, and when the teacher names one. In any other case, the skill says not to ask about one.